An agent built on the Claude API is taking too long per task, and its owner is sorting candidate speedups into those that raise the cost of a task and those that do not. Two candidates land firmly on the paid side: concurrent subagents and hedged requests. Adopting one of them means each task costs more, which makes the owner's cost limit the first thing to settle. With no limit given, the assumption is that total cost per task stays at or below today's.